**Just checking: business-pulse won't post to my Slack unless I say so, will it?**

Right, it won't. Under the business-pulse skill in Anthropic's small-business plugin, a Slack post happens only if Slack is connected and you confirm, because writing to Slack requires explicit approval. After presenting the brief, Claude offers once: "Should I post this to your Slack?" It also offers once, "Want me to save this as a file?" Saving uses the Files connector if available and means a copy in your drive, not a second HTML download beside the artifact. Should you say no or not respond, Claude moves on and doesn't ask again.